A friend sent Kofi, a librarian, a Claude Code mod that promises background noise and three bell notes when Claude finishes. He opened the Claude Desktop app and heard silence.

Theme sound needs a loaded mod, a running session, and sound switched on. It also requires Claude Code v2.1.329 or later in the Code tab.

1. Kofi saves the mod's directory under `~/.claude/skills/` so it loads when a session starts.
2. In the Code tab, he sends a first message to start a local session.
3. He finds the speaker button in the session's title bar and selects it if it's crossed out. The icon turns blue when sound is on. With this mod, the three notes play once as confirmation and the noise fades in.
4. He sends another message and hears the notes when Claude finishes.

The menu beside the speaker button changes the volume or turns off the noise.